Following a reorganization, Lena was given a different role in her company's Claude organization. Now she can't edit the packaging mockups she migrated last month, and she fears they're about to be erased.

Her projects moved from standalone Claude Design to Claude, where working on them depends on her role including the Artifacts permission. Her new role doesn't have it. When a role loses Artifacts after the move, nothing is deleted. Lena can still open her projects from a link, export them, and delete them.

Three things are blocked: she can't edit the projects, change their sharing, or use Claude on them. These come back once her role has Artifacts again, so she asks an owner of her organization to add it. Meanwhile, she can export the current mockups for the printer.